Before a customer's support agent ships at Delight.ai, it passes two checks, according to software engineer Clara Park. The final go-ahead comes from the customer's own QA team. Ahead of that, Park's team validates every agent with automatically generated conversations run at scale, which are produced from two inputs: a user persona and a scenario to test. The internal tool that does this is the team's regression testing tool, built with Claude Code.